More integrations give a customer more surface area for constructing workflows that rely on a startup's product, Anthropic argues in its Founder's Playbook. The systems to connect with are the ones target users already depend on, including data pipelines and project management tools. For building those native integrations quickly, the guide points founders to Claude Code as part of its advice on creating workflow lock-in.